**A value on a read isn't always a stored Claude Tag setting**

Reading a Slack channel through the Claude Tag API, a beta for Claude Enterprise organizations only, can return a reply mode that a person selected in Slack. That mode still isn't treated as a stored setting. Likewise, a channel started from another channel (a code channel) has a starting model that doesn't count as one. With only those values in place and no Bundle ever attached, an API change can record a `ccr_agent_updated` Activity Feed event whose `updated_fields` includes `is_virtual`, the name indicating that nothing had been stored or attached earlier.